`--accept GAP-ID` is the risk-acceptance argument of the `/gaps` skill in Anthropic's regulatory-legal plugin, the Regulatory Counsel plugin in the claude-for-legal repository. When the skill runs with it, Claude is told to record two things for the named gap: the rationale for accepting the risk, and the acceptor, meaning who accepted it. Claude then sets the gap's status to risk-accepted.

```
/gaps --accept GAP-ID
```